Under five minutes is the time an engineer needs to self-onboard to Claude Code at Doctolib, whether starting from VS Code, JetBrains or the command line, according to Anthropic's case study. Setup includes pulling prompts, custom commands and subagents from a shared repository kept by the platform team. The tool reached Doctolib's entire development team after the healthcare company had piloted it with 30 engineers.